No new sessions are coming from a schedule on your self-hosted Claude Managed Agents server, and its runs report an error. What you do next depends on the state of the scheduled deployment. An active one keeps its schedule while every run fails, so resolve the reported problem. A paused one needs its creator to fix the error and then unpause it. For an archived one, set up another scheduled deployment with an agent that's active.